**Evaluating programmatic tool calling before a wide rollout**

Programmatic tool calling (Claude API, code execution tool `code_execution_20260120` or later) lets Claude call tools from code, and its savings vary with workload shape. When the fit is unclear, a measurement settles it. Take a representative sample of the application's traffic and run it both with and without `allowed_callers`, the tool field in which a code execution tool version is listed to let code call that tool. Then compare billed input tokens for the two runs. The check belongs before the feature is enabled broadly.